**Drafting a migration checklist from Claude Opus 5 to Opus 5.5 or 5.6. What thinking-related items belong on it?**

Two Claude API behaviors change. First, the default for `output_config.effort`, the setting that controls thinking depth, goes from `high` on Claude Opus 5 to `medium` on Claude Opus 5.5 and Claude Opus 5.6. If you relied on the old default, send `output_config={"effort": "high"}` explicitly.

Second, search your code for `thinking={"type": "disabled"}`. Claude Opus 5 accepts it when effort is `high` or lower. Claude Opus 5.5 and 5.6 keep thinking always on and answer it with a 400 at any effort. Remove the parameter, or send `{"type": "adaptive"}`, and lower the effort where you want shallower thinking.